A platform engineer sends every step of her agent pipeline to the same model and is unhappy with both the bill and the wait. CodeRabbit, an AI code review platform, matches Claude model tiers to task complexity in its planning system to optimize for cost and latency. Anthropic's May 27, 2026 article gives the split by tier name, without version numbers. Opus drives the orchestration loop and the higher-level strategic work of understanding the problem and setting overall direction. Sonnet takes that output and sequences it into structured planning steps. Haiku handles narrowly scoped operations such as context distillation and targeted tool use, where the question is specific enough that a smaller model can answer it well.